Among the edits made by `/claude-api migrate`, the `claude-api` Agent Skill's model migration subcommand, are fixes for breaking parameter changes. One example is removing `temperature`, `top_p` and `top_k` for Claude Opus 4.8 and Claude Opus 4.7. Another is this conversion of the thinking setting:

```text
thinking: {type: "enabled", budget_tokens: N}
→ thinking: {type: "adaptive"}
```

Where applicable, the subcommand also converts assistant-message prefill patterns to structured outputs.